**Are Claude Code commit counts only available to Console organizations?**

*I always thought pull request and commit numbers came from the Claude Code Analytics API alone. We're a Claude Enterprise org, so are we out of luck?*

No, both of Anthropic's product analytics APIs carry Claude Code metrics. As a Claude Enterprise organization, you read them from the user activity data in the Claude Enterprise Analytics API, which reports each user's daily Claude Code sessions, commits, pull requests, lines of code, and tool actions.

The Claude Code Analytics API is the counterpart for organizations that use the Claude Platform. Its daily per-user figures are sessions, lines of code, commits, pull requests, tool acceptance, and estimated cost by model.